**Q: Our manifest for the Claude Office add-in validated cleanly. Doesn't that mean the model connection is fine and we can deploy?**

Validation doesn't tell you that. A manifest that points at an unenabled model deploys fine and then fails silently at the first user message.

For that reason, Step 6 of the `claude-for-msft-365-install` setup wizard confirms before deployment that a model actually answers. At least one of **Claude Sonnet 4.5** or **Claude Opus 4.5** (or newer) has to respond. Outlook has a higher bar: **Claude Opus 4.7** or **Claude Sonnet 5** (or newer), so for Outlook the checks should run against one of those rather than the Sonnet 4.5 used in the wizard's example commands. The verified model name goes into the setup log.